**Q: I have an allow rule that matches my Bash command, yet the Claude Code GitHub Action denies it. The command contains `{{json .State}}`. Doesn't a matching allow rule always let it through?**

A matching allow rule stopped being enough for that kind of command. Claude Code 2.1.359 (January 5, 2027) changed Bash handling in SDK apps and in the GitHub Action. Outside auto mode, commands with rare syntax, such as `{{json .State}}`, began going to `canUseTool` or being denied, even if an allow rule matches them.

Your rule can therefore be written correctly and the command can still be refused. The change has two conditions: it covers SDK apps and the GitHub Action, and it applies when the session is not in auto mode.